**Is there a field in the Claude API response that shows whether thinking blocks were dropped, and where?**

Yes, `input_transformations`. Send the beta header `thinking-binding-controls-2026-08-01`, and a response from a model that supports thinking carries this array next to `usage`. An empty array means that nothing was dropped and nothing invalid was let through. Each entry has three fields:

```json
{
  "input_transformations": [
    {
      "type": "thinking_dropped",
      "path": "messages.1.content.0",
      "reason": "prefix_binding_mismatch"
    }
  ]
}
```

The `path` always gives the block's place in the request as you sent it. The position in the 400 "bound to a different conversation" error works differently: it can be lower than your array index if the history has `role: "system"` messages or two consecutive messages of one role.